`thinking.type: "enabled"` is one of three request settings that rule out keeping Claude's 5-minute prompt cache warm with `max_tokens: 0` keep-alive requests. The other two are structured outputs and a forced tool choice. The Claude API rejects a `max_tokens: 0` request that sets any of them, so these workloads should buy the 1-hour cache duration instead. Adaptive thinking, the default on Claude Fable 5.1 and Claude Fable 5.2, is not affected, and requests using it can still be replayed as keep-alives.